Measuring a Claude-powered app on the next model is far less work if the eval from the last tuning effort still exists, because a new baseline can be taken without building the eval again. That benefit shapes the advice given when a `/claude-api hillclimb` run finishes with its eval and flow directory uncommitted. The developer can leave them out of the repository, commit the eval plus transcripts, or commit the eval alone, and the workflow recommends committing the eval.